**Checking access before starting an Inference hooks rollout**

Connecting an AI security server so that it returns allow or deny verdicts on Claude traffic takes the right kind of organization and the right person. The organization has to be on Claude Enterprise. The person doing the setup in claude.ai has to be an **Owner** or the **Primary owner**; someone who is an **Admin** will need to hand the work to one of them. What separates these roles is a single permission, `organization:manage`, which Inference hooks configuration depends on.